**Can I edit or delete a plugin version through the Anthropic Rust SDK?**

*We published a version of an organization plugin and I'd like to fix it in place, or delete it. Skill versions have a delete call, so I figured plugin versions do too.*

They don't. In the Anthropic Rust SDK, `client.skills().versions()` has `delete`, but `client.organization().plugins().versions()` has neither an update nor a delete method. To add and read versions, it offers:

- `create(VersionCreateParams)`: `POST /v1/organizations/plugins/{plugin_id}/versions`, returns `PluginVersion`
- `retrieve(VersionRetrieveParams)`: `GET /v1/organizations/plugins/{plugin_id}/versions/{version}`, returns `PluginVersion`
- `list(VersionListParams)`: `GET /v1/organizations/plugins/{plugin_id}/versions`, returns `Page<PluginVersion>`

The listed types are what you get when you await each call. Of these methods, only `create` writes anything.